**Q: How can I read the rules that Claude Code's auto mode classifier works from? I want to compare the built-in ones with what applies after my own settings, and look at just the git-related rules.**

Two subcommands give you the comparison. `claude auto-mode defaults` prints the auto mode classifier rules built into Claude Code as JSON. `claude auto-mode config` shows those rules with your settings applied.

To filter, use `--label <prefix>`, which prints only the rules whose label starts with that prefix. Matching ignores case.

```bash
claude auto-mode defaults
claude auto-mode config
claude auto-mode defaults --label 'Git Destructive'
```

The third command requires Claude Code v2.1.208 or later. It matches from the start of the label, so supply the label's opening words.